`limits.max_streams_per_session` (environment variable `CMA_LIMITS__MAX_STREAMS_PER_SESSION`) caps the event streams that clients can have open for one session and its threads on a self-hosted Claude Managed Agents server. The cap applies on each server separately. Its default is `64`, and the value `0` means there is no limit. A client that tries to open another stream once the limit is reached receives a `429` error.